Hostname-based rules are what an agency network needs when Claude Desktop is connected to Claude for Government. A network administrator looking for published IP addresses to allow will not find any, because none are released for the two destinations involved. The traffic is HTTPS on port 443, and the two hostnames to allowlist are those of the Claude for Government host and its sign-in service.